Supplying the inputs, calling the app and scoring the output are the only parts of an eval runner that depend on a particular Claude app. The Claude API skill's `/claude-api build-eval` workflow therefore asks for three functions, `loadCases`, `runCase` and `gradeCase`, and provides the surrounding machinery as a template. Where the repository has no existing runner to adapt, the file to copy in and complete is `shared/evals/report/runner-scaffold.mjs`.